The founder of a recipe-planning startup has a working integration that lets Claude look up meals from her service. So far she has emailed its address to testers one by one, and she wonders whether there is a public place to list it.

There is: the public connector directory. Her integration is a remote MCP server, a hosted service that offers tools to Claude, and the remote HTTP scaffold reference of the `build-mcp-server` skill in Anthropic's `mcp-server-dev` plugin names the directory among the ways to connect users. It appears alongside two direct routes, `claude mcp add --transport http <name> <url>` in Claude Code and Settings → Connectors → Add custom connector in Claude Desktop or Claude.ai.

Anthropic maintains a submission guide for listing in the public connector directory, and that guide is where the founder should start.